**Which method calls make Claude's tool runner back off and treat the history as mine? Python and TypeScript, please.**

With the tool runner (beta), in Python the signal is calling `append_messages()` inside the loop. In TypeScript there are two: `pushMessages()` and `setMessagesParams()`. After any of these, the runner skips its automatic append of that turn's assistant message and tool result, and you supply them yourself if the turn should count.

TypeScript also offers `runner.params` for reading the current request parameters, for instance `runner.params.max_tokens`. Python's `set_messages_params()` is not on the list: it changes parameters such as `max_tokens` while the runner keeps appending automatically.